**"The bundle grants write access to what an entry names"**

This wording shows up when a Bundle update sends the read-only list, `read_only_repositories`, without the write access list, `repositories`, and a newly added entry names a repository that is already writable. You then pick the outcome. For read-only access, put both lists in the request. To retain write access, delete from your list whatever `error.details.repositories` reports. The Claude Tag API, which is in beta and open only to Claude Enterprise organizations, labels this `400` error `repository_writable`.